**`json`, `anthropic` and `client`: setup for Claude tool use in Python**

`import json`, `import anthropic` and `client = anthropic.Anthropic()` prepare a Python program for tool use on the Claude API. The client reads its key from the `ANTHROPIC_API_KEY` environment variable, so the constructor is called without arguments. The `json` module is needed later, when `json.dumps(result)` serializes the tool's output for the `content` field of a `tool_result` block.

```python
import json

import anthropic

client = anthropic.Anthropic()
```